A print shop lets Claude work the screen of an aging desktop layout program to set up jobs. It ran on Claude Fable 5 through the Claude API, and the first trial on Claude Fable 5.2 ends in a 400 error before anything happens on screen.

The request still declares computer use with a `tools` entry of type `computer_20251124`. Claude Fable 5 accepts that tool with its beta header. Claude Fable 5.2 rejects it with a 400 error on every platform except Amazon Bedrock.

On `claude-fable-5-2`, the shop declares the computer use toolset, `computer_toolset_20260801`, in place of the older tool. A team that runs Claude Fable 5.2 on Amazon Bedrock wouldn't see this error, but the shop calls the Claude API, so the change is required.